Choosing how a Claude API response is displayed by the Anthropic CLI (`ant`) comes down to seven options. You can browse in an interactive TUI with `explore`, take indented JSON from the default `auto`, or ask for `json`, `jsonl`, `yaml`, `pretty` or `raw`. All of them are values of one global flag, `--format`. Leaving it off at a terminal sends list and retrieve commands (and `stream` before version 2.17.0) into `explore`.

```sh
ant models list --format json
```